Tracing a family line through ship manifests takes a genealogy assistant dozens of turns, and some of them go to a cheaper Claude model. Worried that this model will choke on reasoning written by another, the developer is sketching a table of which thinking blocks to remove for which model.

No such table is needed. Each `thinking` block's `signature` records the model that produced it, and the Claude API leaves out any block that the current model cannot read, without failing the request. Every model should get the same `messages`, thinking blocks included. Removing blocks yourself loses that reasoning for good when the conversation returns to the model that wrote it.

There is one exception. For a model that doesn't accept mid-conversation `role: "system"` messages, such as Claude Sonnet 5, omit those messages from its requests only and keep them in the stored history.